Gathering details is the stage of the Enterprise Frontier Safeguards (beta) application where five other teams come in: Legal, Finance, cloud admins, Product and Security. They hold most of the answers, so send your requests early. Your own contribution is a government ID and a selfie, needed if you haven't verified your identity in Anthropic's Verification Portal. Security provides a contact who is reachable 24/7, and for applications on Claude Platform that contact has to be on your email domain.